Before hiring a second instructor, the owner of a music school wants to see how much money is flowing in and out and which months tend to be quiet. Her accounting is in FreshBooks.

The listing for the FreshBooks connector for Claude covers this under "Track Revenue and Cash Position." It says the connector gives a real-time read on money coming in and going out. It also names three things a user can ask Claude to do: compare periods, flag slow months, or summarize the overall cash position. She could ask Claude to compare this quarter with the previous one, then to flag her slow months, and finally to summarize her cash position. The answers come directly from her FreshBooks account, according to the listing.